Auditing, analytics and compliance work can rely on data gathered after a Zoom meeting has finished, while real-time monitoring cannot. The partner-built Zoom plugin in anthropics/knowledge-work-plugins draws this line for one interface, which it says offers historical data only once the meeting ends and integrates with neither WebSockets nor webhooks. That interface is Zoom's Reports API, and the plugin calls it unsuitable for monitoring a meeting in progress.